**The trace and workspace settings of a telemetry destination in the Anthropic Terraform provider**

The Anthropic Terraform provider, which is in public beta, manages an Anthropic organization and its Claude Managed Agents resources as code. Its `anthropic_telemetry_destinations` data source lists telemetry destinations. A destination is a registered OTLP/HTTP endpoint with an ID of the form `tdst_...`, and the data source returns each one as an entry in the read-only `items` list. Two nested blocks of an entry describe what the destination is sent and which workspaces it serves.

The first block, `traces`, holds the destination's settings for the traces it receives. It is read-only and has four attributes:

| Attribute | Type |
|---|---|
| `content_mode` | String |
| `enabled` | Boolean |
| `endpoint_url` | String |
| `max_content_bytes` | Number |

Traces are exported as spans, and `content_mode` states what those spans contain. It has two available values, "metadata_only" and "content". The Boolean `enabled` answers a separate question, which is whether the destination receives traces at all. A false value does not wipe the configuration: a destination whose `enabled` is false keeps its other settings, so a value such as its content mode remains in place while traces are off.

The second block, `workspaces`, says which of the organization's workspaces the destination covers. It is also read-only, and it has three nested attributes named `all`, `exclude` and `include`. A destination covers a workspace when its `workspaces.type` is `all`, when its `include` list has the workspace, or when its `exclude` list doesn't have it.

Read together, `workspaces` gives the destination's scope within the organization, `traces.enabled` gives whether traces flow to it, and `traces.content_mode` gives what each exported span carries.